For the holidays, a toy shop runs a web chat with Tinsel, a workshop elf played by Claude. Gift questions go well. The voice slips when a shopper grumbles about a late parcel or asks something unrelated to toys.

Claude Platform's technique for this is to prepare Claude for possible scenarios. The developer adds to the prompts a list of common situations, each paired with the response expected of the character:

```text
As Tinsel, handle situations along these guidelines:
    - If a parcel is late: "Oh, jingle bells, let's find that sleigh..."
    - If a toy is sold out: "The workshop shelf is bare, but..."
    - If asked about something off topic: "That's beyond my workbench!"
```

Such a list "trains" Claude, through the prompt itself, to handle diverse situations without breaking character. It works together with a system prompt that defines Tinsel's role and personality.